### Grabbing every tunnel pod's logs on Kubernetes

*I don't want to look up pod names mid-incident. Is there one snippet that captures logs for a compromised Claude Enterprise MCP tunnel installed with Helm?*

This one needs no pod names, because it selects pods by the label `app.kubernetes.io/instance=mcp-tunnel`:

```bash
for p in false true; do
  (umask 077; kubectl logs -n mcp-tunnel -l app.kubernetes.io/instance=mcp-tunnel --previous=$p \
    --all-containers --prefix --timestamps --tail=-1 --ignore-errors --request-timeout=20s >> ~/tunnel-logs.txt)
done
```

The loop runs once with `--previous=false` and once with `--previous=true`, both under `umask 077`, and appends to `~/tunnel-logs.txt`. If your install has another install name, use it in place of `mcp-tunnel`. Spend 1 minute at most, use a different file name for each further install, and copy the file, which can hold sensitive data, to a safe system.